# Reference: cloud, self-hosted and Remote Control sessions in Claude Code 2.1.325

Four changes in the November 13, 2026 release of Claude Code, version 2.1.325, concern sessions that run on, or are reached from, another machine.

| Area | What 2.1.325 changed | Condition or exception |
|---|---|---|
| Claude Code on the web, cloud scheduled tasks, Cowork cloud sessions | They were changed to start despite `sandbox.failIfUnavailable`. | The hosted container has no command sandbox. |
| Self-hosted runners | They were changed to refuse a session whose session folder or repository path is a symbolic link. | A `checkout` hook's checkout is exempt. |
| A cloud or self-hosted session's connection | Requests for settings, permission rules, hooks or status were changed to return less or be refused. | What applies in the session stayed the same. |
| Remote Control | `/resume` and `/teleport` were changed to disconnect first. | This happens when the connected session has a share link, or when that can't be checked. |

## Reading the table

An administrator who sets `sandbox.failIfUnavailable` should not expect it to stop the three hosted products from starting.

A shorter answer to a settings or hooks request over a session's connection is not evidence that the configuration was dropped. The release narrowed what can be requested and left the rules in force untouched.

Remote Control is the feature that connects a session to a phone or browser. After `/resume` or `/teleport` has disconnected it, run `/remote-control` to connect again.